**New to prompt caching here. Do Anthropic's SWE-bench Pro costs for Claude assume that every input token is billed fresh on every turn?**

No, they assume caching. Costs on Anthropic's SWE-bench Pro subset are priced the way a customer's organization is metered. For each request in a run, the prompt carried over from before counts as a cache read, and the tokens that are new in that request count as a 5-minute cache write. The token counts come from the usage records of the runs themselves, and Anthropic checked the pricing against a customer ledger. Claude Fable 5.2 is a partial exception: the same metering was applied to each attempt's token totals instead of to each request separately, so its costs are estimates.